The setup summary and the config profile page of Claude for Manufacturing, a plugin in Anthropic's claude-plugins-official repository, show a plant's commercial rates by state and never by value. Typical lines read "Labor rate: confirmed, given by Pat Doyle on 2026-10-02", "Burden rate: set in environment" and "Downtime cost per hour: not set". One exception applies: a placeholder, meaning an assumed figure recorded when the person answering did not know the real rate, may show its value. The config profile contract of the `onboarding` skill allows this because a placeholder is not the plant's number.